Eager to finish before the weekend, the infrastructure lead for a language-tutoring app wants Claude's safety records stored in her company's Google Cloud project, and she plans to download Anthropic's setup file and run it right away.

What she is setting up is customer-owned storage, part of Enterprise Frontier Safeguards (EFS), which is in beta. It keeps a workspace's Sealed Safety Data in a bucket in her own cloud account, here on Google Cloud Storage. The first step comes before any download: a review of her Google Cloud organization policies.

The review answers two questions. Do the policies let the Terraform setup file create its resources? Do they let it give Anthropic access to the bucket? In practice she allows the required accounts if domain-restricted sharing is on, then checks the policies covering keys, locations, deletion, retention and network access. Creating and testing the bucket is step two.